Two-step quote grounding is a prompt structure that limits Claude's hallucinations, meaning incorrect or context-inconsistent text. Step one collects exact quotes and supplies a set reply for when none exist. Step two confines the analysis to those quotes, which are cited by number.

```text
<report>
{{REPORT}}
</report>

1. Extract exact quotes from the report that are most relevant to integration risks. If you can't find relevant quotes, state "No relevant quotes found."

2. Use the quotes to analyze those risks, referencing the quotes by number. Only base your analysis on the extracted quotes.
```

Hallucinations are reduced by this structure, not ruled out.